**Q: So I've got the right token for flagged messages now, I'm pretty sure, but my shell still has Anthropic variables exported from other projects. Could those matter for Safety Cases API reads on Claude Platform?**

Yes, they're worth clearing. What to unset depends on the error that the flagged message read returns.

For a 403, or for a 404 on every read, unset `ANTHROPIC_API_KEY` and `ANTHROPIC_AUTH_TOKEN` if they hold credentials other than the access token for flagged messages:

```bash
unset ANTHROPIC_API_KEY ANTHROPIC_AUTH_TOKEN
```

For a 401, the credential is invalid, expired, or revoked. Get a new access token for flagged messages, and unset `ANTHROPIC_AUTH_TOKEN` if it holds an old token:

```bash
unset ANTHROPIC_AUTH_TOKEN
```